**My Claude Managed Agents agent has effort set to high. If I override the model for one session, it inherits that effort, correct?**

It does not. In Managed Agents (beta), a per-session `model` override, passed through the `agent_with_overrides` form of `agent` on session create, doesn't carry over the agent's own `effort`. An override that omits `effort` runs at the default effort level of the model it names. To keep high effort, state it in the override, where it sets the session's effort level:

```python
agent = {
    "type": "agent_with_overrides",
    "id": "agent_abc123",
    "model": {"id": "claude-opus-5-6", "effort": "high"},
}
```

That Python value gives this one session `high` effort on `claude-opus-5-6`.